**How are content blocks supposed to be laid out on an HTML page from the Claude for Manufacturing plugin?**

They go in bordered panels. The plugin's shared house style guide, `shared/artifact-style.md` in `anthropics/claude-plugins-official`, puts content on a `--paper-raised` card surface sitting on the `--paper` page background, with a hairline border and a small radius:

```css
.panel {
  background: var(--paper-raised);
  border: 1px solid var(--line);
  border-radius: 4px;
  padding: 1.5rem;
}
```

Two layout rules come with that. Panels stack using `gap`, not margin. A wide table gets its own `overflow-x: auto` wrapper, so that the table scrolls inside its box and the page as a whole never scrolls sideways.